**Q: I already made `#zmmtg-root` full-viewport with `z-index: 9999 !important`, and my Zoom Meeting SDK web page still shows a black screen. What else?**

That CSS fix addresses only the case in which your app's layout covers the Zoom UI in Client View. The Meeting SDK troubleshooting guide in the partner-built Zoom plugin for Claude lists three other things that can produce a "black screen". Camera permission may have been denied, or no video was started. In Component View, the SDK's other web view, your container may be `display:none` or have `height: 0`. Finally, global CSS resets may be breaking Zoom's layout; the guide warns elsewhere against using `* { margin: 0; }` and advises scoping styles to your app.